A developer finds a product like theirs among Claude Platform's examples and wants to copy its label. The match may not hold, since each example is only a typical version. A summarizer that follows instructions an end customer placed in a file is classified differently from one that only summarizes. Support assistants, meeting recaps, shopping assistants, and domain or company-data assistants split in similar ways. The developer should look at what their own end customers can do, because that determines whether the offering is promptable or non-promptable.